The study sponsor, as described in Section 10.5 guidance of the clinical-trial-protocol skill in Anthropic's anthropics/healthcare repository, holds overall oversight of the trial. Its regulatory submissions include the IND (for drugs) or IDE (for devices), safety and annual reports, and amendments. The sponsor also handles funding, monitoring and quality assurance (QA), data management through the electronic case report form (eCRF) and database, safety reporting, study supplies and site support. At closeout it is responsible for the final report, results posting and archiving.